A junior lawyer is drafting a reply to a supplier and mentions to Claude that the supplier has threatened to sue. He still has to hand his supervisor something today and wonders what he will get.

A litigation threat is an escalation trigger in the legal-response skill of Anthropic's Legal Productivity Plugin, meaning a sign that a templated reply should not be used. When one is detected, the skill tells Claude to take five steps:

1. **Stop**: do not generate a templated response.
2. **Alert**: inform the user that a trigger has been detected.
3. **Explain**: describe which trigger it was and why it matters.
4. **Recommend**: suggest the appropriate escalation path (senior counsel, outside counsel or a specific team member).
5. **Offer**: provide a draft clearly marked "DRAFT - FOR COUNSEL REVIEW ONLY" rather than a final response.

That marked draft is what he can bring to his supervisor.